# Pairing Session: Reading Message Batch Results in Rust

Two developers are finishing a tool built on the Anthropic Rust SDK. Their Message Batch, a group of Claude API requests submitted together, has just ended. The variable `batches` holds `client.messages().batches()`.

**Noor:** The batch is done, so now we can call `results`. Does it need anything special?

**Tomas:** Bind it with `mut` and pull lines with `try_next` until there are none left.

```rust
use anthropic::types::messages::StopReason;
use anthropic::types::messages::batches::MessageBatchResult;

let mut results = batches.results(&batch.id).await?;
while let Some(line) = results.try_next().await? {
    let id = line.custom_id;
    match line.result {
        MessageBatchResult::Succeeded(result) => match &result.message.stop_reason {
            Some(StopReason::EndTurn) => println!("[{id}] {}", result.message.text()),
            other => eprintln!("[{id}] Stopped: {other:?}"),
        },
        MessageBatchResult::Errored(result) => {
            eprintln!("[{id}] {:?}", anthropic::ErrorEvent::from(&result.error).kind());
        }
        other => eprintln!("[{id}] {}", other.kind()),
    }
}
```

**Noor:** Three outer arms. I thought a request could end in four ways.

**Tomas:** It can: succeeded, errored, canceled or expired. The last arm covers canceled and expired together, and `other.kind()` reports which one it was.

**Noor:** Why is there a second `match` under `Succeeded`?

**Tomas:** That variant doesn't promise a complete answer. The message might have been refused or cut off, so we check `stop_reason` and print the text as a finished reply only when it is `Some(StopReason::EndTurn)`.

**Noor:** And for a failed request, how do we learn the cause?

**Tomas:** Pass a reference to `result.error` into `anthropic::ErrorEvent::from`, then call `.kind()` on the converted value.